**Q: I want to run the pull request review crew from claude-quickstarts on GitHub. What actually runs in Actions?**

The pull request review crew lives in the `pr-review-crew/` folder of the GitHub repository anthropics/claude-quickstarts. It is a set of Claude agents that finds bugs in a pull request, proves each with a failing test, and fixes it, while a person decides what merges. In GitHub Actions it runs through one workflow file, `review.yml`, which has five jobs: crew, write, recount, dismiss and queue. The crew job does the review, write records the results, recount handles approvals, dismiss handles `/crew dismiss` comments, and queue runs in a merge queue. The crew's CI README advises trying the setup on a scratch repository first.